**Ages ago I left an `allow` for `outlook_send_mail` in our local Microsoft 365 connector config. Anything to worry about before we update Claude Desktop?**

Yes, review it first. An `allow` that you set earlier for one of the connector's send tools takes effect when a device updates to Claude Desktop 18.57950.1 or later. If it names the tool exactly and comes from device management, a bootstrap server that device management names, or the Enterprise Admin Console, Claude then calls the tool in the Claude tab without asking the user.

To keep the approval on each call, change the tool to `ask` in the entry's `toolPolicy` before devices update:

```json
{
  "toolPolicy": {
    "outlook_send_mail": "ask"
  }
}
```